Each run of a print shop's checker downloads the current log summary and calls it a pass if the entry count went up. A rewritten log with more entries would slip through.

The Access Transparency transparency log (beta) offers a real test. Only the first run fetches the checkpoint, the signed statement of tree size and root hash, from the checkpoint endpoint. Every later run requests a consistency proof from the tree size it saved, and that response carries the latest checkpoint together with the proof. After the origin line and signatures pass, compare sizes:

* **Smaller than saved:** fail.
* **Equal:** the root hashes must match.
* **Larger:** the RFC 9162 consistency proof must verify from the saved size and root hash to the new size and root hash.